**Exercise set: accepted or rejected? Placing `role: "system"` messages**

Each sequence lists the turns of a `messages` array sent to the Claude Messages API on Claude Opus 5.6. "System text" is a system message carrying content; `tool_addition` and `tool_removal` blocks follow the same rule as `text`. "Effort-only" is a system message with empty `content` that just sets `output_config.effort`, the beta way to change the effort level mid-conversation.

1. user → system text
2. user → system text → user
3. user → assistant `tool_use` → system text → user `tool_result`
4. user → assistant `tool_use` → user `tool_result` → system text
5. user → assistant ending in a server tool result → system text → assistant
6. user → assistant plain text, then effort-only appended
7. user → assistant plain text → effort-only → system text

**Answers**

1. Accepted. It follows a `user` turn and closes the array.
2. 400 error. A content message must be last or have an `assistant` turn right behind it.
3. 400 error. It separates a `tool_use` block from the `tool_result` that answers it.
4. Accepted. A `user` message made of tool results counts as a user turn. Agentic loops use this slot, and it can pass along what the user typed while Claude was busy, with no restart of the turn: `"The user sent the following message while you were working: also update the changelog before you finish."` That relay use excludes Claude Sonnet 5.5 and Claude Haiku 5.5, where the words go in a `text` block after the last `tool_result`.
5. Accepted. A server tool result is the one assistant ending that content may follow.
6. Valid position. Effort-only messages can follow any turn, provided they come after everything already sent.
7. 400 error. Adjacent system messages are judged together under the content rule, and a plain assistant turn cannot precede content.